**We already have a Server-to-Server OAuth app for Zoom. I can just use that for the Zoom plugin's MCP content tools, can't I?**

You shouldn't count on it. The Zoom plugin's zoom-mcp runbook warns: "Do not rely on Server-to-Server OAuth as a supported MCP auth model here." The documented execution path for Zoom MCP content tools in this plugin is user OAuth.

The plugin's README is consistent with that. Its setup example fills `ZOOM_MCP_ACCESS_TOKEN` with the placeholder `your_zoom_user_oauth_access_token`, so plan on obtaining a user OAuth token for these tools.